**Q: What's allowed to come right before a system-role entry in `messages`? My conversations include plain replies and server-side tool use.**

Two kinds of entry may precede a mid-conversation `role: "system"` message in the Claude API: a `role: "user"` message, or an `assistant` message that ends in server-tool use. A plain assistant reply doesn't qualify, so an instruction that arrives after one waits for the next user message:

```json
"messages": [
  ...history,
  {"role": "user", "content": "..."},
  {"role": "system", "content": "..."}
]
```

It also can't be `messages[0]`. The prompt that starts the conversation belongs in the top-level `system` field. These rules apply on models and platforms that support the feature, such as Claude Opus 5; Claude Sonnet 5 lacks it.